Four areas need checking before an MCP (Model Context Protocol) server goes to the Anthropic Directory: how read and write tools are split, the annotations that are required, the limits on names, and the rules on prompt injection. The page linked for these is https://claude.com/docs/connectors/building/review-criteria. They form the pre-submission checklist that `build-mcp-server`, a skill in the `mcp-server-dev` plugin of Anthropic's `claude-plugins-official` repository, says to run once the server works.